**Q: I've run improvement projects for years, and everyone has their own list of what counts as waste. Which categories does the process-optimization skill in Anthropic's Operations plugin use?**

The skill names five kinds of waste in the "Identify Waste" step, the second of its four:

- **Waiting** is time spent in queues or waiting for approvals.
- **Rework** covers steps that fail and need to be redone.
- **Handoffs** are listed because each one is a potential point of failure or delay.
- **Over-processing** means steps that add no value.
- **Manual work** refers to tasks that could be automated.

Claude is told to identify these after mapping the current process and before designing the improved one.